**Q: How detailed should tool descriptions be when the Agent SDK looks tools up on demand? Mine are two words each.**

Add specific keywords. The on-demand lookup in the Claude Agent SDK is called tool search, and it compares the agent's queries with tool names and descriptions. A description containing concrete terms matches more queries than a generic one. Compare these two for the same Slack tool:

- Generic: "Query Slack"
- Specific: "Search Slack messages by keyword, channel, or date range"

The second names what is being searched (messages) and the ways to narrow it (keyword, channel, date range), so it matches more queries. Rewrite your two-word descriptions along those lines, whether the tools come from a remote MCP server or a custom SDK MCP server.